A `session.error` event of type `model_request_failed_error` is what a self-hosted Claude Managed Agents server emits when the `oauth_exchange` supplier can't get a short-lived model gateway token because your assertion callback or your OAuth token endpoint failed. The current turn ends there, yet the session remains usable. For the cause, open the server log and find the line containing `credential supplier failed`.